The `/pre-meeting` skill in Anthropic's Claude for Financial Advisors plugin has a rule called "Cite the meeting." Anything drawn from the meeting-intelligence tool is cited by the meeting's date, plus the meeting ID if the tool returns one. Claude is also told never to attribute a fact to a CRM or planning system when the Zocks MCP connector itself didn't return it. The skill explains that Zocks's tools expose Zocks's own meeting data only, not the systems that Zocks integrates with.